# How to Build the Top Row of a Strip Profile in PptxGenJS

These steps follow the fsi-strip-profile skill from the investment-banking plugin in Anthropic's anthropics/financial-services repository. The skill guides Claude in producing strip profiles, which are company profile slides for pitch books, and its first page is divided into four quadrants.

**Step 1: Set the layout.** Create the presentation with `const pptx = new pptxgen();` and then `pptx.layout = 'LAYOUT_4x3';`. The result is a slide 10 inches wide and 7.5 inches tall, the 4:3 shape that the skill calls standard for investment banking pitch books and insists on.

**Step 2: Draw the accent bar and header.** Every quadrant header must have a narrow colored rectangle to its left, filled with the company's brand color. The header text begins at x=0.45, just right of the bar:

```javascript
slide.addShape(pptx.shapes.RECTANGLE, {
  x: 0.3, y: 0.6, w: 0.08, h: 0.25,
  fill: { color: 'E31937' }  // Use company brand color
});
slide.addText('Company Overview', {
  x: 0.45, y: 0.6, w: 4.5, h: 0.3, fontSize: 14, bold: true, fontFace: 'Arial'
});
```

**Step 3: Fill the two upper quadrants.** Company Overview, at top left, carries headquarters, founding, key stats and a business summary. Business & Positioning, at top right, carries revenue drivers, products and services, competitive position and growth drivers.

**Step 4: Apply the font sizes.** Bullets and body text are 11pt in regular weight, under 14pt bold headers. The skill's font table gives the slide title 24pt bold in the brand color, tables 10pt (9pt when dense), chart labels 9pt and footer or source lines 8pt.

**Step 5: Fix overflow.** When text overflows, drop the font size by 1pt and render the slide again.